Before a pilot of unified Claude (chat and Cowork as one experience) begins, an organization's internal support team has a resource of its own: the IT helpdesk cheat sheet. For mapping out that pilot and the organization-wide launch, admins and IT staff turn to the rollout plan template. Both belong to the end-user rollout kit that Claude Academy provides for Claude Enterprise admins.